**Files in the old Compose directory: copy or redo**

The old Compose directory of a self-hosted Claude Managed Agents stack can hold two kinds of local work besides `.env` and `compose.config.yaml`, which are copied in their own step. Files that you added are copied to the new Compose directory; in your own Compose files, confirm that relative paths still work. Other files that shipped in the old archive and that you edited are handled differently: make the same edits again in the new versions. Copying the old versions over would throw away the new release's changes.